Ingrid's team at a consulting firm already parses the notifications that Zoom posts to their server. They are moving to a persistent connection, and she asks whether the messages will look different.

They will not, according to the WebSockets skill in the partner-built Zoom plugin for Claude: events received over Zoom WebSockets have the same JSON format as webhook events. The top level holds `event` (the name), `event_ts` (a timestamp) and `payload`, which contains `account_id` and an `object`. In the skill's sample `meeting.started` event, `object` has `id`, `uuid`, `host_id`, `topic`, `type`, `start_time` and `timezone`.

```json
{
  "event": "meeting.started",
  "event_ts": 1706123456789,
  "payload": {
    "account_id": "abcD3ojkdbjfg",
    "object": {
      "id": 1234567890,
      "uuid": "abcdefgh-1234-5678-abcd-1234567890ab",
      "host_id": "xyz789",
      "topic": "Team Standup",
      "type": 2,
      "start_time": "2024-01-25T10:00:00Z",
      "timezone": "America/Los_Angeles"
    }
  }
}
```

Ingrid's parser will meet the format that it already reads.